**Q: Negative figures in the dcf-model skill's spreadsheets show with a minus sign and zeros show as 0, correct?**

No on both counts. The dcf-model skill in Anthropic's financial-services repository, which tells Claude how to build discounted cash flow (DCF) models in Excel, shows negative numbers in parentheses with the format `(#,##0)` and explicitly rules out the minus sign. Zeros are displayed as "-", and this is done through number formatting. The skill's example format is:

```
$#,##0;($#,##0);-
```

Its three parts give the display for positive amounts, for negative amounts in parentheses, and for zeros as a dash. These conventions follow the standards of the xlsx skill.